An engineering manager named Oluwaseun leads a team that keeps its code review checklist and deployment procedure in a repository. They are Claude Code project skills: folders under `.claude/skills/`, each holding a `SKILL.md` instruction file, such as `.claude/skills/deploy/SKILL.md`. The team has started using the same repository in a Claude Tag channel, and Oluwaseun plans to paste the procedures into the channel by hand so that Claude has them there too.

He can skip the pasting. Project skills that are committed to a repository also load when that repository is used in a Claude Tag channel. The condition is that the skills are committed, so he confirms that `.claude/skills/` is in version control:

```bash
git add .claude/skills/
git commit -m "Add project skills"
```

Committing the directory is also how a team shares project skills in Claude Code.